A QA engineer who tests web forms with Claude in Chrome runs `claude --chrome` one morning, and Claude Code exits at startup:

```text
Claude in Chrome is blocked by your organization's managed MCP configuration (managed-mcp.json). An administrator can allow it with allowClaudeInChromeWithManagedMcp in device policy.
```

IT had just deployed `managed-mcp.json`, the file that fixes the set of MCP servers with exclusive control. A user who could otherwise run Claude in Chrome gets this message once the file is present.

The fix is `allowClaudeInChromeWithManagedMcp`, which lets the built-in Claude in Chrome server run alongside that file. It counts only in managed settings on the device: an MDM profile, the HKLM registry, or `managed-settings.json`. Server-managed settings and user-writable sources have no effect, so an administrator must deliver it by MDM, GPO, fleet management, or another process with administrator privileges.